Arjun has translated a tokenizer from C. Most tests pass, but a few error messages point one character away from where the old program pointed, and all of them involve names beginning with an underscore.

An example row for C-family source languages in the Claude Code Migration Kit's `templates/RULEBOOK.md` describes this trap. It concerns `isalpha()` at identifier start, the check on an identifier's first character. The row advises deciding the identifier-start and continuation character sets explicitly and never reaching for the target's "is alphabetic" helper unchecked, because target helpers disagree with C's `isalpha()` on underscore and locale. The evidence it gives comes from the kit's Run 2, where `_` accepted at identifier start gave one-byte-off error offsets. Arjun writes both character sets into his rulebook and replaces the helper call.